**Q: I've always understood that enabling Claude Code's sandbox auto-approves sandboxed Bash commands out of the box. Why am I being asked now?**

That was the behavior of older versions. The setting behind it, `sandbox.autoAllowBashIfSandboxed`, defaulted to `true` before v2.1.324 and defaults to `false` from that version on.

With `false`, sandboxed commands go through the regular permission flow, so your allow rules and your permission mode decide whether a command runs without asking. The **Mode** tab of the `/sandbox` panel calls this regular permissions mode.

If you'd like most sandboxed Bash commands to skip the prompt, set `autoAllowBashIfSandboxed` to `true` explicitly in your `sandbox` block, next to `"enabled": true`. From v2.1.345, it doesn't approve commands in auto mode.